**Turning a reference into a clickable link**

Oskar is styling the answer panel for a pet supply store's Claude assistant. The design calls for a labeled link after each sentence, and he wonders whether he must match Claude's wording back to the article database to find the address.

He doesn't. The store's backend sends each article to the Claude API as a `search_result` block with citations enabled, using the web address as its `source`. Each citation, of type `search_result_location`, gives back that `source` and the article's `title`:

```python
{
    "type": "search_result_location",
    "source": "help.example.com/refunds",
    "title": "When you get your refund",
    "cited_text": "Refunds arrive within 5 business days.",
    # ...plus a few fields that locate the quote
}
```

From this citation, shown as Python, Oskar uses `source` as the link target and `title` as the label. The customer sees: Your refund arrives within 5 business days (When you get your refund).